**Quick one. If I can import it from `anthropic`, it's stable until the next major release, right?**

No. Being importable makes something technically public, and the Anthropic Python SDK doesn't treat that as a stability promise. Library internals that are reachable but not intended or documented for external use can change in backward-incompatible ways in a minor version. This is one of the package's exceptions to SemVer (Semantic Versioning), which it otherwise generally follows.

The useful test is whether the piece is documented for developers to use. `client.messages.create()` on the `Anthropic` client is a documented interface. An object you discovered only by reading the package's files falls on the other side, and code built on it may need changes after a minor upgrade.